A host that reconnects to a running process needs to see which background work is still going. The Claude Agent SDK for TypeScript covered this in release 0.3.239: once `initialize` is repeated on a process that is already running, a snapshot of the live background tasks comes after it. The snapshot is delivered as a `background_tasks_changed` message.